**Moving an agent with default policies to Amazon Bedrock**

An agent whose custom tools all leave their permission setting unstated needs one change before it runs on Amazon Bedrock or on a self-hosted Claude Managed Agents server. There, its `agent.custom_tool_use` events would arrive with no `evaluated_permission`, leaving the client without the verdict it reads before executing a call. Give at least one of the agent's custom tools an explicit `permission_policy`, placed beside `input_schema`, with `always_allow`, `always_ask` or `auto` as its type.